Four checks settle whether a picture from a remote Model Context Protocol (MCP) tool has any chance of arriving in a Claude Messages API response. Did the request send `mcp-client-2026-11-21`? Did the tool finish without reporting an error? Is the model something other than Claude Mythos Preview or a Claude 4.7 or earlier model, such as `claude-opus-4-7`? Does the request avoid a Microsoft Foundry deployment hosted on Azure? A "no" to any of them means the MCP connector (beta) always drops the image.